Writing files and running commands, yes; searching or fetching from the web, no: that is the tool profile of a test-writing specialist in Claude Managed Agents (beta). You get it by subtraction. Leave `agent_toolset_20260401` on through `"enabled": True` in `default_config`, and add `configs` entries that set `"enabled": False` for `web_fetch` and `web_search`. The Python SDK call below creates such an agent for a multiagent roster.

```python
test_writer = client.beta.agents.create(
    name="Test writer",
    description="Writes and runs tests, and reports results with output.",
    model="claude-sonnet-5-6",
    system="Write focused tests, run them with the given command, and report pass/fail.",
    tools=[{"type": "agent_toolset_20260401",
            "default_config": {"enabled": True, "permission_policy": {"type": "auto"}},
            "configs": [{"name": n, "enabled": False} for n in ("web_fetch", "web_search")]}],
)
```